`min_tokens_to_init` sets how many tokens a conversation needs before `InstantCompactingChatSession` creates its first session memory, the summary later used for compaction. The class comes from the Claude Cookbook's Python recipe "Session memory compaction", where the default is 7500. Unlike traditional compaction, this initial creation happens proactively and in the background. The check looks like this:

```python
def _should_init_memory(self) -> bool:
    return (
        self.session_memory is None
        and self.current_context_window_tokens >= self.min_tokens_to_init
    )
```